**The agent file in a Claude Code plugin**

An agent file is a Markdown document with YAML frontmatter, the block of fields between two `---` lines at the top. According to the plugin-dev agent-development skill, four frontmatter fields are required: `name`, `description`, `model` and `color`. A fifth field, `tools`, is optional. The Markdown body below the frontmatter becomes the agent's system prompt.

```markdown
---
name: agent-identifier
description: Use this agent when [triggering conditions]. Typical triggers include [scenario 1 in prose], [scenario 2 in prose], and [scenario 3 in prose]. See "When to invoke" in the agent body for worked scenarios.
model: inherit
color: blue
tools: ["Read", "Write", "Grep"]
---

You are [agent role description]...
```